**Stopping local edits: change the host or change the agent?**

Two fixes come to mind when files of a `read_only` memory store get modified inside a Claude Managed Agents self-hosted sandbox (beta). The host-side one, a read-only volume at the store's path, makes the work item fail, so the session's memory setup never completes. The agent-side one works: remove whatever can write around the file tools. That means supplying no custom tools or MCP servers that write to the sandbox's filesystem and turning off `bash`.